**One container from a paused agent is still up, but it seems cut off from Git now. Can I leave it and unpause? Self-hosted Claude Managed Agents.**

If you suspect that sandbox, stop it first. A sandbox that is still running when you unpause the agent can regain both Git access and gateway access, and the pause itself can't stop a compromised sandbox. Stop each one that you have doubts about before sending the unpause request.

Consider the interrupted tool calls too. Once a session receives its next message, a call that the pause interrupted can run again in a sandbox with the same `/workspace`. If that call was, say, a file deletion, it could hit the same files. Archiving the session prevents the repeat, but it is irreversible and the session can lose `/workspace`.